One hour is the default maximum lifetime an issuer allows for client assertions, the JWTs your back end sends when using signing in with Claude (beta). Stay within the issuer's limit and keep lifetimes short, as an interceptor can use a captured assertion up to its expiry. Your identity provider also has to put a precise value in `aud`. Saving the settings on the Claude Console's **Client authentication** tab reveals it, labeled **Expected audience**.